**Variant rows in a commerce-agents family record**

A variant in Anthropic's commerce-agents backend model is one purchasable combination of a product family's options. It inherits the title, description and image, which describe the family, and it may override any inherited field; a color with its own image is one case. Within the family's details, each variant appears as a compact row holding its id, option values, price, stock and only the fields that differ from the family. The backends guide shows this row for a small Trail Tee:

```text
{"product_id": "V-1", "price": 24.0, "in_stock": true, "option_values": {"size": "S"}, "variant_of": "P-88"}
```